Teachers using a lesson-planning app report that connecting to the district's document server shows "connection failed" with no way to sign in. Ahmed, the app's developer, finds that his HTTP wrapper treats every non-success status as a fatal error and throws away the response headers.

His app acts as a Model Context Protocol (MCP) client, and the MCP specification 2026-07-28 sets a requirement that this wrapper breaks. MCP clients MUST be able to parse `WWW-Authenticate` headers, and they MUST respond appropriately to `HTTP 401 Unauthorized` responses from the MCP server.

The header matters because a server can place its Protected Resource Metadata URL there under `resource_metadata`, which leads the client to the authorization server. It can also carry a `scope` parameter. Ahmed should handle the 401 as its own case, keep and parse the header, and use the `resource_metadata` URL when it is present.